Local session endpoints in the Claude Compliance API deal with sessions on users' machines. On September 24, 2026, they came out of beta for one group of sessions: Claude for Microsoft 365 sessions in Excel, PowerPoint, Word, and Outlook. Those sessions are recognizable by their `product_surface` field, whose value begins with `office_agents`. The announcement named only these four applications.